Paying more per token does not buy a larger window among these five Claude models. A 1M context and 128K max output come with Claude Haiku 5.5, priced from $0.10 input and $0.50 output per million tokens, just as they do with Claude Sonnet 5.6 at $2 and $10, Claude Opus 5.6 at $4 and $20, and Claude Fable 5.2 at $8 and $40. The same limits at the highest base price of the group, $10 for input and $50 for output, describe the legacy model Claude Fable 5.1.